An organization's custom conversation retention period can indirectly remove cloud sessions: when it deletes a chat, the cloud sessions Claude started from that chat are deleted too, just as with any other deletion of the chat. Likewise, the sessions produced by a scheduled task's runs vanish once the task is deleted. A default expiry is not among the causes, because remote session transcripts in the Compliance API (Claude Enterprise only) have no default retention period.